A machinist turned estimator sees a bore diameter in a drafted estimate and wants to check it without hunting across the customer's print. The rfq-to-quote skill in the Claude for Manufacturing plugin addresses this at Gate 3, the stop where the estimator confirms or corrects the internal model of the part. Claude shows every modelled feature together with its dimension and its source. The source is either the drawing view and zone the dimension was read from, or the general note that was applied to the feature. The skill gives its reason plainly: a feature list with no sources asks the estimator to re-read the drawing to check it. With the view and zone beside the bore, he knows where on the print to look before confirming.